A deployment of self-hosted Claude Managed Agents serves one tenant at one trust level. Environments inside a deployment don't keep trust levels apart. The server API key reaches every environment, and every caller with a role can run sessions in every environment. Those sessions get whatever network and files are within reach of that environment's workers, the programs that run the agent's shell and file tools.